**How the Process Street listing describes its value**

The Process Street listing on the Claude marketplace makes a claim about what its integration offers. It says the integration provides "real operational context and a controllable, auditable way to work inside your existing processes." The stated result is that teams find it easier to get answers and take action directly within Process Street. These are the listing's words about the integration.